**Q: I want my S3 skills folder to show up at `/mnt/workspace/skills/` in my Bedrock agent's sandbox. Is any location fine?**

That path breaks two rules. For Claude Managed Agents on Amazon Bedrock, the `mount_path` of an `s3_mount` skill entry is where the S3 folder is mounted in the sandbox. It cannot be `/mnt/workspace`, `/mnt/memory` or anything under either, and it cannot end in `/`.

The beta Create Agent endpoint accepts a path under `/mnt/` made of letters, digits, `.`, `_`, `-` and `/`, with no empty, "." or ".." segment. The limits are 1024 characters in total and 255 per segment, where a segment is the text between two `/` or after the last `/`. This value is valid:

```json
"mount_path": "/mnt/team-skills"
```